**Exposing a C# method as an MCP tool**

To make a C# method available to an LLM through a Model Context Protocol (MCP) server, and to describe both the method and its inputs, a developer annotates it with attributes. In the weather tutorial's forecast method, `latitude` and `longitude` each carry a text description, while the `HttpClient client` parameter has none. The C# MCP SDK pattern is `[McpServerTool, Description("...")]` on the method and `[Description("...")]` on the inputs.

```csharp
[McpServerTool, Description("Get weather forecast for a location.")]
public static async Task<string> GetForecast(
    HttpClient client,
    [Description("Latitude of the location.")] double latitude,
    [Description("Longitude of the location.")] double longitude)
```